After years of typing every header by hand, a developer building a climbing-gym membership bot distrusts how short this command is. It names no API version and no beta opt-in, so surely something is missing:

```bash
ant --debug beta:agents list
```

The `ant` CLI for Claude Platform fills in both, and the `--debug` flag, which prints the HTTP request and response to stderr, makes that visible. An example trace of the command includes these lines:

```text
Anthropic-Beta: managed-agents-2026-04-01
Anthropic-Version: 2026-10-21
```

Neither value was passed on the command line. Agents are a beta resource, and commands under the `beta:` prefix automatically send the appropriate `anthropic-beta` header for their resource. The `--beta <header>` flag exists only for overriding that default, for example to opt into a different schema version.